A freelance developer is rewriting the checkout page of an online bakery. He is unsure whether the change is risky enough to hide behind a switch, what to call that switch, and how to release it to customers gradually.

The `featureops` skill in the Unleash Feature Flags plugin for Claude Code addresses each of these doubts. A feature flag is such a switch around a piece of code, and `featureops` manages flags with Unleash. It evaluates whether a code change needs a flag at all. It creates flags with consistent naming and wraps code behind them. For the gradual release, it plans progressive rollouts. Later, when a flag has gone stale, the same skill handles cleaning it up.